`STATES.md` in the fraud-detection skill of `anthropics/healthcare` describes Vermont's Medicaid policy as a DVHA index of about 25 supplement PDFs spread across two hosts. Files on vtmedicaid.com can be fetched with curl, which returns 200. Files on dvha.vermont.gov need a browser, since Incapsula answers curl with a 403. The checklist adds that Vermont has no standalone Physician or Lab manual and that its home- and community-based services (HCBS) waivers fall under DAIL.